**`--api-key-stdin`, `--debug` and `--base-url` in the `ant` CLI**

`--api-key-stdin` lets you pipe an API key to `ant`, the Anthropic CLI. In version 2.0.0, the first to use Claude API version `2026-10-21`, a piped key goes out as `Authorization: Bearer <key>`, and so does a key in `ANTHROPIC_API_KEY`. The `--debug` request log reflects this:

```text
# Before
X-Api-Key: <REDACTED>

# After
Authorization: Bearer <REDACTED>
```

If `--base-url` or `ANTHROPIC_BASE_URL` points at a proxy or gateway that reads `X-Api-Key`, change that proxy to take the key from `Authorization`.